Amazon Bedrock limits Claude requests to 20 MB, and Claude Models on Google Cloud (Google managed) limits them to 30 MB; both are partner-operated. The Anthropic-operated platforms, Claude Platform on AWS, Claude Models on Google Cloud (Anthropic managed), and Microsoft Foundry, support Messages and Token Counting requests of up to 32 MB. All of these figures are below the 128 MB that the first-party Claude API allows for Messages. Each platform's own documentation has the current values.